# Troubleshooting List RBAC Role Permissions

List RBAC Role Permissions is the Claude API endpoint, found in the beta API reference, that shows which permissions an RBAC Role grants: `GET /v1/organizations/rbac_roles/{rbac_role_id}/permissions`.

**Start from a minimal request.** Compare a failing call with this one, which sends the key as a Bearer token. The `anthropic-version` header shown here is optional.

```bash
curl https://api.anthropic.com/v1/organizations/rbac_roles/$RBAC_ROLE_ID/permissions \
    -H 'anthropic-version: 2026-10-21' \
    -H "Authorization: Bearer $ANTHROPIC_API_KEY"
```

**The call returns HTTP 400.** Two of the endpoint's own error codes share this status, so the status alone does not tell them apart. Read `error.details.error_code` in the response body, where the value may be `organization_type_not_supported` or `parent_organization_required`. Confirm the plan as well: only Claude Enterprise organizations have the RBAC Roles API.

**The call returns HTTP 404.** Look for `rbac_role_not_found` in `error.details.error_code`. Check the value placed in the `rbac_role_id` path parameter, which has to be the ID of the RBAC Role. In the curl command above, that value comes from `$RBAC_ROLE_ID`.

**The error matches none of those codes.** The endpoint can also return the Claude API's general HTTP errors, as any method can.

**Only 20 permissions come back.** Twenty is the default page size, not necessarily the role's total. The optional `limit` query parameter accepts values from 1 to 1000, so adding `?limit=1000` to the URL requests the largest page. If `has_more` is `true` in the response, further results remain.